# Building up a response handler for Claude Fable 5.2, one branch at a time

Suppose a TypeScript service calls `claude-fable-5-2` with the beta `fallbacks` parameter, which makes the Claude API re-run a policy-declined request on a fallback model. The handler below grows in three stages.

**Stage 1: the refusal branch stays.** Adding `fallbacks` does not eliminate refusals. When the final response has `stop_reason: "refusal"`, every model in the chain refused. A refusal is a decline for safety reasons, and `stop_details` describes it with a `category` and an `explanation`.

**Stage 2: name the serving model.** Look for a `fallback_message` entry in `response.usage.iterations`, treating a missing list as empty. Report `response.model` only if the stop reason is not `refusal`, since the fallback model may have declined too.

**Stage 3: keep unfinished work moving.** `tool_use` means Claude wants a tool called, so run it and continue. `pause_turn` appears in agentic flows and means the model paused and can be resumed.

```typescript
if (response.stop_reason === "refusal" && response.stop_details) {
  console.log(
    `Refused: ${response.stop_details.category} - ${response.stop_details.explanation}`,
  );
}

const fallbackRan = (response.usage.iterations ?? []).some(
  (entry) => entry.type === "fallback_message",
);
if (fallbackRan && response.stop_reason !== "refusal") {
  console.log(`Served by ${response.model}`);
}

if (response.stop_reason === "tool_use") {
  // execute the requested tool, then continue
} else if (response.stop_reason === "pause_turn") {
  // resume the paused turn
}
```

Dropping the second half of the stage 2 condition would print "Served by" for a request that no model answered.